**Flash cards: small details in Claude Managed Agents for PHP (beta, SDK 1.0.0+)**

Versions of the Claude PHP SDK before 1.0.0 require a `type:` argument on most `::with()` calls, so the answers assume 1.0.0 or later.

**Card 1.** *What arguments does `BetaManagedAgentsAutoPolicy::with()` take when you set the auto permission policy?*
None. The object becomes `permissionPolicy:` in `BetaManagedAgentsAgentToolsetDefaultConfigParams::with()`, and that result becomes `defaultConfig:` in `BetaManagedAgentsAgentToolset20260401Params::with()`. With this policy, a tool call can pause until you approve it.

**Card 2.** *How many config entries switch off both of an agent's web tools?*
Two, one per tool, placed in the agent toolset's `configs:` array. Both classes come from `Anthropic\Beta\Agents`.

```php
configs: [
    BetaManagedAgentsWebFetchToolConfigParams::with(enabled: false),
    BetaManagedAgentsWebSearchToolConfigParams::with(enabled: false),
],
```

**Card 3.** *Which type of session resource lacks an `id`?*
`memory_store`. Resources are the items attached to a session. A loop over `$client->beta->sessions->resources->list($session->id)->data` that reads `$entry->id` and `$entry->type` should `continue` when it meets that type.

**Card 4.** *Which class does a webhook handler catch around `$client->beta->webhooks->unwrap()`?*
`Anthropic\Core\Exceptions\WebhookException`, which the method throws when it does not return a typed event.

**Card 5.** *Against which key does `unwrap()` check a webhook's signature?*
`ANTHROPIC_WEBHOOK_SIGNING_KEY`.

**Card 6.** *You want an overview of your environments, then one in particular. Which calls do you make?*

```php
$environments = $client->beta->environments->list();
$env = $client->beta->environments->retrieve($environment->id);
```

The first call is made with empty parentheses. The second takes the environment's ID and returns that single environment.